Names and email addresses of an organization's current members come from List organization users in the Compliance API, not from Security posture results. What the Security posture response offers for an attester is a user ID, the same one recorded as the `actor`'s `user_id` on the attestation activity, so the two records can be matched. The ID is found in the `user_id` field of the attestation's `attested_by` object.